**For an architecture diagram: which Claude platforms get labeled "third party"? I've put everything with AWS, Google or Microsoft in the name in that box.**

One item needs to come out of that box. The third-party platforms serving Claude are Amazon Bedrock, Google Cloud Vertex AI and Microsoft Foundry. Claude Platform on AWS has AWS in its name, but Anthropic operates it, and it offers same-day parity. It is a separate platform from Amazon Bedrock with its own feature availability: web fetch, for example, is GA on Claude Platform on AWS and not supported on Bedrock. Draw the first-party Claude API and Claude Platform on AWS as Anthropic's, and draw Bedrock, Vertex AI and Foundry as the third-party group. Still check per-feature availability before writing code for any of the four cloud platforms.